**The work-product header in is-this-a-problem**

The `is-this-a-problem` skill, part of the product-legal plugin in Anthropic's claude-for-legal repository, instructs Claude to prepend a work-product header to a triage reply under one condition: the reply is being pasted into a ticket, document or channel broadly shared with non-legal people. The header text lives in the `## Outputs` section of `~/.claude/plugins/config/claude-for-legal/product-legal/CLAUDE.md`. It differs by user role, which is recorded under `## Who's using this`. The skill marks its place with this placeholder:

```
[WORK-PRODUCT HEADER — per plugin config ## Outputs]
```